**Quick one: which addresses go in an IP-based egress rule for a Claude Enterprise MCP tunnel's traffic to Anthropic?**

Use the ranges that Anthropic's IP addresses page lists as *inbound*, and allow outbound TCP 443 to them. The label can trip people up, because the rule on your firewall is outbound while the ranges you copy into it are the ones marked inbound. The tunnel stack itself needs no inbound firewall rules. These ranges apply to the stack's connections to Anthropic, such as the tunnel client's and the setup component's. Destinations such as your MCP servers, a registry mirror, or cosign's verification hosts are separate and need their own rules.